Back from a day of meetings, an executive faces a wall of private messages and cannot tell which ones still need an answer. Steve Klementowski, VP of AI at Cyera, described in a Q&A on Cyera's Claude use a DM triage that he runs manually for this. It goes through all his direct messages and asks two things: has he responded yet, and does he need to? For messages that need a reply, it researches his calendar, Google Drive, Notion, past call recordings and Snowflake, then drafts a response. Klementowski goes into Slack and hits send himself. He estimated that each run probably saves him 30 minutes.